**Q: If I take Claude Sonnet 5.5 down from its default effort on agentic coding, what do I lose, and can I get it back?**

The default is `high`. At `medium`, Claude Sonnet 5.5 scored 62.7% against 77.8% on Anthropic's internal agentic-coding benchmark (one attempt per task). On the SWE-bench Pro subset it gave up about 7 points for about 59% of the cost per task (two runs each).

For long-horizon coding that is a real tradeoff, but re-running failures turns it into a saving: run everything at the lower level, then repeat only the failed tasks at a higher one. This needs a reliable failure signal, such as tests, and each first-pass failure takes two runs' worth of wall-clock time.